# Where a `/fork` copy runs in Claude Code

The `/fork` command copies a Claude Code conversation into a new background session, listed in agent view (a research-preview feature), while the original keeps running. Two sessions can now change code, so the copy's location matters.

## The general rule

Claude Code instructs the copy to create a worktree of its own (a separate git checkout) before making code changes, except when the copy edits in place. Outside a git repository the instruction goes only to a copy moved out of a hook-created worktree. With no `WorktreeCreate` hook, such a copy edits in place.

A copy that is moved out of your worktree receives a further instruction: never edit, run commands in, or enter that worktree. This holds regardless of the isolation setting.

## Cases by starting point

1. **The session moved into its linked worktree after starting.** The copy begins where the session was before that move and, unless it edits in place, works in its own worktree there. If your worktree is on a branch and the copy's task builds on your work, it is told to base its new branch on yours, because your branch remains checked out in your worktree. The confirmation ends with `runs in the origin tree`.
2. **The session was launched inside a linked worktree, and the repository has a main working tree.** The copy starts in the main working tree under the same own-worktree rule, without the branch instruction. The confirmation again ends with `runs in the origin tree`.
3. **The session was launched inside a worktree of a bare-repository layout.** No main working tree exists, so the copy stays put and the confirmation ends with `edits this checkout`.

That last note also appears when worktree isolation is turned off in a session outside any linked worktree, since the copy then edits the files you have open.